Output longer than the 128K tokens that Claude Sonnet 5.5 allows on the synchronous Messages API is possible by moving the job to the Message Batches API, where a beta feature permits up to 300k output tokens. Among Opus models, versions 5.5, 5, 4.8, 4.7 and 4.6 support it. Claude Sonnet 5.5, Claude Sonnet 5, Claude Sonnet 4.6 and Claude Haiku 5.5 do as well. The header that enables it is `output-300k-2026-03-24`.